**Q: What happens to everyone's roles if I turn off SCIM group mappings in Claude Enterprise?**

Existing members keep the roles they currently have. Disabling group mappings in a Claude Enterprise organization also gives you back the ability to assign member roles and seat tiers manually, which isn't possible while a mapping is enforcing them.

Watch the new arrivals, though. With group mappings disabled, new members are assigned the User role. If you want a new member to have custom role permissions, change that person's role to "Custom". For example, an engineer provisioned the day after you disable mappings starts as a User until an admin makes that change.